The example `manifest.json` in the build-mcpb skill (Anthropic's mcp-server-dev plugin) shows the shape of an MCPB manifest, the file describing a bundled local MCP server. It declares `"manifest_version": "0.4"` and a matching `$schema` URL. Its other top-level fields are `name`, `version`, `description`, `author`, `server`, `user_config` and `compatibility`, with `server` holding `type`, `entry_point` and `mcp_config`.

```json
"$schema": "https://raw.githubusercontent.com/anthropics/mcpb/main/schemas/mcpb-manifest-v0.4.schema.json",
"manifest_version": "0.4",
"name": "local-files",
"version": "0.1.0"
```